To say "Hello, Claude" from a Ruby script and print the answer, pass three keyword arguments (`max_tokens`, `messages` and `model`) in one call, then print the `content` of the result. The client here takes its key from the `ANTHROPIC_API_KEY` environment variable by default.

```ruby
require "bundler/setup"
require "anthropic"

anthropic = Anthropic::Client.new

message = anthropic.messages.create(
  max_tokens: 1024,
  messages: [{role: "user", content: "Hello, Claude"}],
  model: Anthropic::Model::CLAUDE_OPUS_5_6
)

puts(message.content)
```

The method doing the work is `messages.create`, called on a client from the Anthropic SDK for Ruby.